**My request to list environments failed with a 400. Where in the body do I look to find out which error it was?**

Check `error.details.error_code` in the response body. For the Claude API's beta List Environments endpoint (`GET /v1/environments`), two codes are documented in that field, both with HTTP status 400: `claude_code_key_creator_not_member` and `organization_on_hold`. Because they share a status, the status alone won't tell them apart, and your error handling needs to read the code. These two are not the only possible failures, since any method, this one included, can also return the API's general HTTP errors.